`tool.call`, `prompt.submit`, and `tool.check` are events to look for in the `hooks:` lines that `claude plugin validate` prints for a Claude Code mod, a plugin that runs code inside Claude Code. With `tool.call` and `prompt.submit`, the mod sees every tool call and every prompt and can change them, for example by changing a Bash command before it runs. With `tool.check`, the mod can approve or deny a tool call before a permission prompt appears, for example approving a Bash command with no prompt. Some organization rules and hooks take precedence over a `tool.check` answer.